**The Claude directory developer portal after publication**

The developer portal at claude.ai/directory/manage is where a developer submits a connector or plugin to the Claude directory, and it remains the place to keep the listing current once it is live. There is no separate tool for published listings. Two common kinds of change skip resubmission entirely: a developer does not resubmit to Anthropic to change the tools of a listed MCP (Model Context Protocol) server, or to change the files of a listed plugin.